**Five terms for Resumable Messages**

**Resumable Messages.** A beta capability of the Messages API in which a single assistant turn spans several requests. On the Claude API it is supported by Claude Opus 4.8 and by Claude 5 and later models. A cloud platform might support fewer.

**Beta header.** A request header that opens access to experimental features and new model capabilities that haven't yet become part of the standard API. For this feature the request must include `anthropic-beta: resumption-2026-10-08`.

**Pause.** What the API can do when a response stops at `max_tokens`, at the server timeout, or with `pause_turn`. The client later sends the complete blocks back so that Claude carries on from the stopping point.

**Resumption token.** The value returned with a pause and sent back to continue the turn. It is opaque: whoever has it can't read the output it contains. The client keeps it between requests.

**Zero data retention (ZDR).** Resumable Messages are eligible for it. Because the token sits with the client, a pause under ZDR creates no extra retention. Two limits go with this eligibility:

- A model can have data retention requirements of its own, and those keep applying when Resumable Messages are on.
- Message threads and Message Batches are ineligible for ZDR. Adding Resumable Messages to them doesn't make them eligible, and removing the feature doesn't either.

Put together, a plain Messages API request with the beta header can pause and resume under ZDR, subject to the chosen model's own requirements. The same long job sent through Message Batches is outside ZDR.